The Airtable connector for Claude lets a user treat data stored in Airtable as input to work being done in Claude. Its Claude marketplace listing gives one example: building a landing page using content that the user has organized in Airtable. In that case Airtable holds the content, and the landing page is the piece of work produced in the Claude conversation.